# Questions and Answers: In-Client OAuth for Zoom Apps

The answers below come from the Zoom Apps SDK OAuth reference in the Zoom plugin, a partner-built Claude plugin in Anthropic's knowledge-work-plugins repository.

**What does the frontend do in In-Client OAuth?**
It authorizes the user inside Zoom without a browser redirect. The frontend fetches a `codeChallenge` and a `state` from the app's backend, adds a listener with `zoomSdk.addEventListener('onAuthorized', ...)`, and calls `await zoomSdk.authorize({ codeChallenge, state })`. When the event fires, the listener posts `event.code` and `event.state` to the backend.

**How is a code challenge produced?**
It is one half of a PKCE (Proof Key for Code Exchange) pair. In Node.js, a random verifier is created first and then hashed:

```javascript
const verifier = crypto.randomBytes(32).toString('hex');
const challenge = crypto.createHash('sha256').update(verifier).digest('base64url');
```

**How does an authorization code become tokens?**
A Zoom App sends `POST https://zoom.us/oauth/token` with four parameters: `grant_type=authorization_code`, `code`, `redirect_uri` and `code_verifier`. The last one holds the PKCE verifier.

**How does the app identify itself in that request?**
It uses the header `Authorization: Basic base64(CLIENT_ID:CLIENT_SECRET)`, meaning the client ID and client secret are joined by a colon and base64-encoded.

**Which scopes are listed for Zoom Apps?**
The "Required Scopes" table has four entries. `zoomapp:inmeeting` covers in-meeting functionality and is marked the most common. `user:read` allows reading the user profile, `meeting:read` allows reading meeting details, and `meeting:write` allows creating or modifying meetings.